`ZOOM_ZAK` is the host authorization token among the environment variables for a Zoom Meeting SDK integration in Unreal. The partner-built Zoom plugin, in the GitHub repository anthropics/knowledge-work-plugins, lists its requirement as "Host start": it is needed when a meeting is started as host. Its value is obtained through the Zoom REST API token flow.